Onboarding or removing a colleague on Claude Platform on AWS is AWS IAM work. Membership in the organization is managed through IAM, and access to one particular workspace is granted or denied by IAM policies that reference the workspace's ARN. There's no option to add or remove users on a single workspace. Automation that expects to handle membership through the Admin API needs to be redirected to IAM, as parts of the Admin API are not currently available on Claude Platform on AWS.